Marta runs infrastructure for a travel company whose Model Context Protocol (MCP) server has six copies behind a load balancer. When the booking tool pauses to ask a traveler for a seat preference, the answer sometimes lands on a copy that never saw the question. Her workaround is pinning each client to one machine and keeping a shared database of half-finished conversations.

The Multi Round-Trip Requests (MRTR) pattern in the MCP 2026-07-28 specification removes the need for both. It gives servers a standardized way to ask for additional information while processing a client request, without a shared storage layer across server instances and without stateful load balancing. The server encodes any context it needs into `requestState`, an opaque string that the client echoes back when it retries. The copy handling the retry needs nothing beyond what that retry request contains.